# The Data retention page in the Claude Console: a tour of the EFS storage controls

A workspace that uses Enterprise Frontier Safeguards (EFS, in beta) with customer-owned storage sends data to a bucket that your organization owns. For an Amazon S3 bucket, a few Claude Console controls decide what goes there, and they differ a great deal in reach.

**Sealed Safety Data storage** names the bucket for the workspace's Sealed Safety Data. **Safety Case and Transcript storage** is a second, separate setting. During a move to a new bucket, select the new bucket under **Sealed Safety Data storage**. If the second setting also points at the old bucket, change it as well. Save once both are right.

**Not copied to your storage** is an option under **Safety Case and Transcript storage**. It is the narrow switch: Transcripts and Safety Cases stop going to your bucket, and nothing else changes. While the bucket still receives Sealed Safety Data, go no further with retirement. Don't delete the storage destination, and don't remove Anthropic's access.

**The cards** on the workspace's Data retention page are the broad switch. Selecting any card other than **Enterprise Frontier Safeguards** and saving takes your bucket off the workspace. Two consequences deserve attention before you save:

- A workspace that no longer sends Sealed Safety Data to your bucket leaves EFS.
- The **Anthropic managed** card turns Anthropic Human Review back on by default.

Changing the card is the opening move when you stop using a bucket altogether. Repeat it for each workspace that uses the bucket. Removing Anthropic's access to the bucket belongs at the very end, and it's done outside the Console, by removing the bucket's IAM roles.